**`ant apply .` in the Daytona demo setup**

`ant apply .` is the one-time setup command for the claude-quickstarts Daytona demo. It is run from `managed-agents/self-hosted-sandboxes/webhook-demo/`:

```sh
ant apply .
```

The command reads the agent from `agents/webhook-demo.md` and the self-hosted environment from `environments/webhook-demo.yaml`, shows the plan, and creates both once you approve. Their IDs are recorded in `claude-lock.json`. Because the five webhook-started providers share that directory, the command is run once whichever of them is deployed.